**I expected the Go SDK to hand me Claude's batch results as a slice. Which call returns it?**

The Go pattern for the Claude Message Batches API is a stream that you iterate over. Once the batch has ended, open it with `ResultsStreaming`, passing the batch ID and an empty params struct:

```go
stream := client.Messages.Batches.ResultsStreaming(ctx, batch.ID, anthropic.MessageBatchResultsParams{})
defer stream.Close()
for stream.Next() {
    result := stream.Current()
    fmt.Println(result.CustomID)
}
if err := stream.Err(); err != nil {
    log.Fatal(err)
}
```

There are four steps: defer `stream.Close()`, advance with `stream.Next()`, take each result from `stream.Current()`, and check `stream.Err()` after the loop. Results arrive in any order, so if you collect them, key them by `CustomID`.